**We restrict what some of our staff can open in MyCase. Am I correct that connecting it to Claude won't give them a way around those restrictions?**

You are correct. With the 8am MyCase plugin for Claude, each person signs in using their own MyCase account, and every request Claude makes runs as that person, under the MyCase permissions they already have. Claude can see and change only what that MyCase user can see and change. A staff member who cannot view or edit a record in MyCase, 8am's legal practice management software, therefore cannot view or edit it by asking Claude either. The permissions the firm has already set in MyCase determine Claude's reach for each user.